Consider a service that sends prompts to Claude and does nothing with Files, Skills, or other resources. It authenticates through Workload Identity Federation and needs only the OpenAI-compatible chat endpoint, Models, and Messages, with streaming and token counting, inside the workspace of its federation rule. The OAuth scope meant for that kind of workload is `workspace:inference`.